**Keeping one container through a multi-turn Skills conversation**

Suppose Claude creates a sales dataset with the `xlsx` Agent Skill and the user then asks for total revenue. The second Messages API request should run in the container that the first one created. It still lists the Skills and the `code_execution_20250825` tool, and it adds the identifier from the previous response. With the Anthropic Python SDK, these are the values passed to `client.messages.create`:

```python
container = {
    "id": response1.container.id,
    "skills": [{"type": "anthropic", "skill_id": "xlsx", "version": "latest"}],
}
tools = [{"type": "code_execution_20250825", "name": "code_execution"}]
```

Reuse comes from the `id` field inside `container`.